# Questions and answers: from an idea to a started job with `/big-bets`

`/big-bets` has Claude find and rank high-value jobs for a repository or an idea, working in a Claude Code cloud session (a session that runs on cloud infrastructure). It is in public beta on some plans and is unavailable in organizations with the HIPAA configuration.

**Where do I type the command?**
There are two places: the Claude Code prompt, or a new cloud session.

**Is there a prerequisite?**
Yes, you need access to auto mode.

**Can I tell it what I care about?**
Text placed after the command narrows the search to a goal or an idea:

```text
/big-bets cut our cloud bill
```

**I tried to open a new cloud session and saw "Your new session couldn't start". Do I have to retype my prompt?**
No. It has been returned to the box you sent it from. What to do next depends on the cause. After a lost connection, check your internet connection and any VPN or proxy you use, then send it again. After a server error, wait a moment and resend. If the notice comes back, visit status.claude.com.

**Where do the results appear?**
Claude posts them in the cloud session when the run finishes, with an estimate of what each job is worth.

**How do I get Claude to do one of the jobs?**
Send the job's number as a reply in that session. People who have artifacts available can also open the linked artifact and click **Start** on the job they want. That prepares a message, which you then send.